An audiobook producer feeds manuscript chapters to Claude to list character names for the narrator. Its developer guesses each chapter's cost beforehand by dividing the character count by a number picked from memory, and nobody in the studio trusts the result.

Token counting on the Claude API replaces that guess. It is the strategy to use before a request is made, when the question is what the input will likely cost. In the TypeScript SDK, `client.messages.countTokens` returns an object, and its `input_tokens` field is the number of input tokens.

```typescript
const countResponse = await client.messages.countTokens({
  model: "claude-opus-5-6",
  messages: [{ role: "user", content: chapterText }],
  system: "List every character name in this chapter.",
});
console.log(countResponse.input_tokens);
```

Multiplying that number by the model's input price, which is $4 per 1M tokens for `claude-opus-5-6`, gives an estimated cost for the input side of the call.